During testing of a subscription sign-up form, a QA tester playing the customer reloads the browser tab while a support agent is guiding her through the fields. She wants to know how the application should cope. The Zoom plugin's Form Completion Assistant use case (in anthropics/knowledge-work-plugins) lists this among its common challenges: "Customer refreshes page during assistance." Assistance here is a co-browsing session, in which the agent views the customer's form through the Zoom Cobrowse SDK.

The recommended solution is to implement auto-reconnection, and the use case points to an Auto-Reconnection Guide for the details. A separate best practice in the same use case covers the typed values: it saves the form's state to `localStorage` under the key `form_draft` before assistance and restores the fields when the page reloads.